Checking a parts shelf only when something is missing is always too late, according to an example in Anthropic's Small Business plugin, which favors a steady reordering rhythm over a fire drill. For that reason Claude is instructed to propose a repeating Google Calendar block for deciding what to reorder, provided the calendar is connected and a run has just proved useful to the owner. The proposal comes a single time and is abandoned if declined or ignored. It forms Step 4 of the `restock` skill.